The Claude Agent SDK Excel Demo is not limited to making new workbooks. Its data analysis feature works on spreadsheets that already exist: the app can analyze them and extract insights from them, and it also demonstrates how to manipulate existing spreadsheet data. The Excel Demo is Anthropic's Electron desktop sample powered by Claude, and it is meant for local development only, so it should not be deployed to production or used at scale.